**Spend limit and credit activity types**

In the Claude Compliance API feed (`GET /v1/compliance/activities`), these activity types describe organization spending controls:

- `platform_spend_limit_created`: an org-level fixed-dollar spend limit was created.
- `platform_spend_limit_updated`: the limit's amount changed, the limit was snoozed, or its snooze was removed.
- `platform_spend_limit_deleted`: an org-level spend limit was removed.
- `platform_spend_limit_alert_emails_updated`: spend limit alert email addresses and role targets were updated.
- `platform_prepaid_credits_purchased`: prepaid credits were purchased for the organization.